Code review at a real estate portal turned up a subtle ordering bug. The function that removes closed-listing projects from claude.ai looks at the status code first, retries anything in the 500s or a 429, and only afterward reads the response headers.

The header check belongs at the top. When the Compliance API's Delete project call for a project in the new projects experience doesn't return 200, the first matching rule applies, and the first rule is that a response with `x-should-retry: false` must not be repeated. A 503 or 429 carrying that header is a stop signal, even though those statuses otherwise call for a retry.

After stopping, the function can call Get project details, using a key with `read:compliance_user_data` that covers the project's organization. If the project comes back, it is not deleted yet. These endpoints are available to Claude Enterprise organizations only.